**Is it safe to rerun after "reached its run limit"?**

*Our Claude Approvals check says "repo/change_risk reached its run limit". Most classifiers passed, so a rerun only retries the stuck one, correct?*

Don't count on that. A rerun can discard every classifier's result, and that includes the passing ones. When Claude Approvals, the check on GitHub pull requests that reports who still has to approve, shows a title with your classifier's name like that one, or the generic **A classifier reached its run limit**, you have two ways to try again. Push a change to the diff, or post this comment on the pull request:

```
@claude approvals rerun
```

Weigh the possible loss of passing results before you comment.